**Two refusals that come from the organization**

Jonas, a logistics coordinator, wants quicker answers from Claude in Slack while rescheduling deliveries. He sends `@Claude !fast`, and Claude declines with a reply that mentions his organization.

The `!fast` command in Claude Tag (Claude working in Slack) turns on fast mode, which gives faster output at a higher cost per token. Two refusals come from the organization level, and they call for different responses.

```text
Fast mode isn't turned on for this organization. An organization owner can turn it on.
```

This one can be fixed: Jonas asks an Owner to allow fast mode.

```text
Fast mode can't be changed for organizations with restricted compliance settings.
```

This reply means the organization's compliance settings don't allow fast mode, so Jonas works at standard speed. Reading the exact wording tells him which case he is in.